**Two speed settings that may not stack**

In a wedding-planning assistant, most turns are small talk about colors, while a few involve seating charts with many constraints. The app already tells Claude to work harder on those few turns. Now the developer also wants to skip reasoning to make the chat snappier.

The existing behavior is per-message effort on the Claude API, which varies effort (how many tokens the model spends) between user turns while keeping the cached prefix. The new idea is turning thinking off, or turning off only up-front thinking, which some models accept and others reject.

These thinking settings may not combine with per-message effort. Anthropic's per-message effort documentation says which combinations work, so the developer should check it for the target model before building on both. If the pair is unsupported, each option can be timed separately on the eval and one chosen.